Costs on Anthropic's internal defect-search benchmark are list costs of each run's Claude Managed Agents sessions: tokens, with prompt caching applied, plus session runtime. One exception concerns Claude Fable 5.2 running without subagents, where runtime came to under 0.2% of a run's cost and was omitted. Cache duration also affects the total, because writes to the 1-hour cache cost more than 5-minute writes. Five Claude Opus 5.5 runs at `high` that partly used the 1-hour duration were therefore priced from token counts at 5-minute rates.